**Starting a Python verifier for Anthropic's Access Transparency log. I have an event from the Compliance API Activity Feed. How do I turn it into the hash that sits at the bottom of the Merkle tree?**

Build a leaf entry first, then hash it. In the transparency log (beta), an entry is one schema-version byte followed by the UTF-8 bytes of canonical JSON. That JSON follows RFC 8785, the JSON Canonicalization Scheme, and holds the version's fields taken from the event exactly as the feed serves it. Hashing follows RFC 6962: leaves get a `0x00` prefix and interior nodes get `0x01`.

```python
import hashlib

def leaf_hash(version: int, canonical_json: str) -> bytes:
    entry = bytes([version]) + canonical_json.encode("utf-8")
    return hashlib.sha256(b"\x00" + entry).digest()

def node_hash(left: bytes, right: bytes) -> bytes:
    return hashlib.sha256(b"\x01" + left + right).digest()
```